**The `Condition` block of a workspace-limited CMEK statement**

`Condition` is the part of the `AllowAnthropicCMEKCrypto` statement that limits an AWS KMS key for Anthropic's customer-managed encryption keys (CMEK) to specific workspaces. The first array takes the Anthropic organization ID. The second takes one compartment ID, a workspace's identifier, for each workspace that uses the key.

```json
"Condition": {
  "StringEquals": {
    "kms:EncryptionContext:anthropic:org_uuid": ["<ORGANIZATION_UUID>"]
  },
  "StringEqualsIfExists": {
    "kms:EncryptionContext:anthropic:compartment_uuid": ["<COMPARTMENT_UUID>"]
  }
}
```